The `/chronology` skill in Anthropic's claude-for-legal repository (litigation-legal plugin) explains that the documents a chronology draws on are often privileged. It names four kinds of protection: attorney-client, work product, common interest and joint defense. According to the skill, in-house matter files are often privileged by default. It adds that eDiscovery productions often contain privileged or unreviewed material, and it singles out rolling productions and common-interest productions as especially likely to do so.